**Claude Agent SDK knowledge carries over to Claude Code**

The Claude Agent SDK teaches mental models that transfer directly to Claude Code, because both are built on the same underlying primitives: tools, sub-agents and hooks. One such mental model is the difference between a tool, which the model chooses to call, and a hook, which fires automatically on a lifecycle event. What transfers is the way of thinking. The exercises in Anthropic's Agent SDK workshop (anthropics/agent-sdk-workshop) target the SDK's Python API and cannot themselves be run in Claude Code.